**Troubleshooting: correct CSS, wrong appearance**

The styles were copied exactly, yet "Link your Claude identity" renders with the wrong text color or padding. One place to look is the site's own style sheet, where a rule, such as one for `.nav a`, may be overriding the button's declarations. Colors and proportions of the Claude button in Claude Platform OAuth (beta) have to stay as specified. Narrowing the conflicting rule restores them: it should leave out any element that has the `claude-button` class.